**Q: Is Claude Max one single plan, or are there levels?**

There are two levels. Claude Max, the paid plan for individual consumers, is offered in a 5x usage tier and a 20x usage tier, and you pick the one you prefer as part of subscribing. That choice appears on each of the three routes into Max. A brand-new user makes it after selecting the Max plan option during onboarding at claude.ai. Someone on a free account, or someone already paying for Claude Pro, makes it right after logging in and selecting "Upgrade to Max." In all three cases, you choose 5x or 20x before the final confirmation.